**What can you build with the text editor tool?**

*Right now I paste code into Claude API prompts and copy the suggestions back by hand, which gets old fast. Is there a feature that lets Claude make the changes, and what do people build with it?*

Use the text editor tool (`str_replace_based_edit_tool`), which lets Claude work directly with your code base by viewing and modifying files. Good fits include:

- Building it into your development tools or IDE.
- A code review system in which Claude reviews code and makes improvements.
- A debugging assistant that helps diagnose and fix issues.
- File format conversion, where Claude helps turn files from one format into another.
- Workflows in which Claude automatically documents your code.

You provide the tool through the Messages API, and it runs in your environment.